While prototyping Claude account login for a fantasy football league, a developer hard-coded a few "random" strings in a config file so that every test looked the same. Before real players arrive, those constants need to go.

Sign in with Claude (beta) calls for three new random values per sign-in, created by the back end and stored with that user's browser session. Each is used at a later point in the five-step flow:

- `state` is checked in Step 2, when the callback arrives.
- The code verifier, the secret in Proof Key for Code Exchange (PKCE), is sent in Step 3, when the code is exchanged for an ID token.
- `nonce` is checked in Step 4, during ID token validation.

```python
import secrets

state = secrets.token_urlsafe(32)
nonce = secrets.token_urlsafe(32)
code_verifier = secrets.token_urlsafe(64)
```

This Python code runs on each click.